# Questions a finance team asks about Claude Enterprise project spend

Finance teams that bill departments from Usage and Cost Analytics API reports usually raise the questions below. The reports group cost by claude.ai project, by project tag, or by both. A project tag is a label that an organization puts on a project, with a key such as `cost_code` and a value such as `CC-4410`.

**Can our organization use these groupings?**
Only if it is a Claude Enterprise organization with access to project tags. Grouping by project and grouping by project tag are both in beta. A Claude Console organization breaks down cost by workspace instead.

**Will every dollar land on a project?**
No. Some cost is listed under no project. Part of the cost of each claude.ai Research run falls there, as does most usage from before reporting by project was available to your organization. Decide who absorbs that cost before you start charging back.

**We tagged a project in the middle of the month. Does the first half move to the new code?**
It stays where it was. Usage counts toward whatever value the project carried when the usage occurred, so tag a project before anyone starts working in it.

**Does Claude confirm that the work matches the cost code?**
Claude makes no such check. People pick the project for their work and the tags on that project, so both are self-reported.

**On what date do last month's numbers become final?**
No fixed date marks them as final. A past month's total for a project or tag value can change even when its rows add up. Keep a saved copy of each month's report, request that month again later, and compare the rows.